**Briefing: The Protocol Metadata File After Step 3**

Anthropic's clinical-trial-protocol skill, part of the anthropics/healthcare GitHub repository, tracks a draft protocol's progress in `waypoints/02_protocol_metadata.json`. Step 3, which writes the intervention details, has Claude update this file once the intervention content is saved.

**What changes.** Claude makes four edits: `step_3_status` becomes "completed", `protocol_status` becomes "intervention_complete", entries are added to the `sections_completed` array, and the notes are updated. This excerpt comes from the skill's example:

```json
{
  "protocol_status": "intervention_complete",
  "step_2_status": "completed",
  "step_3_status": "completed",
  "step_4_status": "pending",
  "notes": [
    "DRAFT for planning purposes",
    "Protocol foundation and intervention details (Sections 1-8) completed",
    "Continue to Step 4 for assessments, statistics, and operations",
    "Requires biostatistician review",
    "Requires IRB approval",
    "Requires FDA feedback",
    "Sponsor TBD items require completion"
  ]
}
```

**What the notes signal.** The example labels the protocol a planning draft with four things outstanding. These are review by a biostatistician, approval from the institutional review board (IRB), feedback from the FDA, and completion of the sponsor's to-be-determined (TBD) items.

**How the status is used afterward.** If Step 3 finds `step_3_status` already set to "completed", Claude warns the user and presents three options. The user can skip ahead to the fourth step, regenerate Step 3 and thereby overwrite Sections 6-7, or exit.

**What waits for Step 4.** A different metadata file, `waypoints/intervention_metadata.json`, is not updated until after Step 4 completes. The file `waypoints/02_protocol_draft.md` is also outside Step 3's output, since Step 4 creates it by concatenation.